**`scroll` versus `scroll_to`**

`scroll` and `scroll_to` sound alike but take different targets in Claude's browser use tool (`browser_toolset_20260801`). `scroll` accepts only a viewport coordinate, as do `mouse_move`, `left_mouse_down`, `left_mouse_up` and `left_click_drag`, whose `from` and `target` are both coordinates. `scroll_to` accepts only an element reference such as `ref_2` from `read_page` or `find`, as do `form_input` and the optional `file_upload`. Either shape works for `hover`, `left_click`, `right_click`, `middle_click`, `double_click` and `triple_click`.